**Can a Claude Managed Agents session just run on some default container, or do I have to describe one first?**

You have to point it at an environment. Creating a session in Claude Managed Agents (beta) requires an `environment_id`, so every session names one. An environment is a reusable configuration template: it holds settings such as the network policy, and containers are spun up from it in Anthropic's infrastructure. Since it is a template, you create it once and pass its ID to later sessions. In TypeScript:

```ts
const env = await client.beta.environments.create({
  name: "my_env",
  config: {
    type: "cloud",
    networking: { type: "limited", allow_package_managers: true, allow_mcp_servers: true },
  },
});
```

The SDK adds `managed-agents-2026-04-01` automatically.